# Ranked candidates in root cause analysis: the root-cause-capa skill

Claude for Manufacturing, a plugin in Anthropic's claude-plugins-official GitHub repository, includes a skill named root-cause-capa. CAPA stands for corrective and preventive action. The skill instructs Claude never to deliver one unqualified root cause. Its output is a set of candidate causes in ranked order, each shown with the evidence that supports it and the evidence that contradicts it.

## Why a verdict is dangerous

The skill's reference document, "Candidate causal chains, and the 8D", states the reasoning in one line: "A confident wrong root cause is worse than a ranked list, because it closes the investigation." It then traces the sequence. People stop looking. A corrective action goes in against the wrong mechanism. That action fails. When the defect appears again, it is a recurrence after a closed CAPA, which the reference calls "the most serious finding in the vocabulary."

## What a candidate looks like

Claude is told to write each candidate as a chain of steps rather than a label, with evidence attached to every step. In the reference's illustrative example, material hardness above nominal leads to accelerated tool wear, which leads to true position drifting out. A chain can be tested link by link, and any link that lacks evidence marks the spot where the reasoning is weak. A one-word cause conceals that spot.

## When the ranking produces a tie

Two candidates sometimes have equal support. The skill tells Claude to present both and not to pick a winner just so the answer looks tidier. The reference treats a stated tie as a real finding: it reports that the available evidence cannot tell the two candidates apart, and it names the test that could.